ZDR eligibility (zero data retention) on Claude Platform covers Resumable Messages but stops short of message threads and Message Batches. Resumable Messages are a Messages API beta, available on select models, that pauses a long response and lets a later request continue it with a resumption token. Message threads and Message Batches are ineligible for ZDR when Resumable Messages are enabled, and they are just as ineligible when the feature is off. A model's own data retention requirements also remain in force for Resumable Messages.